**Pointing a plugin's MCP server at installed packages**

Once a Claude Code plugin's dependencies sit in `~/.claude/plugins/data/<id>/node_modules`, they are outside the install directory where the MCP server's script lives. The server needs to be told where they are. The data directory is available as `${CLAUDE_PLUGIN_DATA}`, which is substituted in MCP server configurations, so the server's `env` assigns its `node_modules` subfolder to `NODE_PATH`.

```json
"mcpServers": {
  "telegram": {
    "command": "node",
    "args": ["${CLAUDE_PLUGIN_ROOT}/server.js"],
    "env": { "NODE_PATH": "${CLAUDE_PLUGIN_DATA}/node_modules" }
  }
}
```